# How to tailor the Claude Code prompt and replies

Four options released in August 2026 let you adjust how Claude Code starts, answers and handles typing. Run `claude --version` first, because each option needs at least the version named in its step.

**1. Pick a starting model.** Version 2.1.236 (August 19, 2026) introduced the `ANTHROPIC_DEFAULT_MODEL` environment variable, which decides the model that new sessions begin on:

```bash
export ANTHROPIC_DEFAULT_MODEL="<model name>"
claude
```

The value is a default only. If you later choose a different model with `/model`, your choice takes priority and is still in effect after a restart. That behavior is what separates this variable from `ANTHROPIC_MODEL`.

**2. Shorten the replies.** Open `/config`, go to Output style and select "Concise". This built-in style arrived in 2.1.237 (August 20, 2026). With it selected, Claude puts results first and drops preamble and narration, and the work itself is done as thoroughly as before.

**3. Catch typos while you type.** The optional `spellcheck` setting, added in 2.1.235 (August 18, 2026), underlines misspelled words in the prompt input. It relies on a spell checker installed on your machine, so make sure `aspell`, `hunspell` or `ispell` is present before you turn it on.

**4. Bind a key to drop a selection.** Release 2.1.234 (August 17, 2026) added a keybinding action named `selection:clear`. Assign a key to it and that key clears text you have selected inside the app. The action also works in the agents view.